**A developer asks:** Before I touch the Claude Console, what should already be working in our SPIFFE deployment?

**Answer:** Workload Identity Federation for the Claude API builds on identities you already issue. At the workload level, check three things:

1. The SPIFFE deployment (SPIRE Server and Agent, or another implementation) is issuing workload identities.
2. Each workload that needs to call the Claude API has a registration entry.
3. Those workloads can obtain JWT-SVIDs, the signed JWT form of a SPIFFE identity. X.509-SVIDs are not accepted.

For the trust domain, you also need a public HTTPS OIDC discovery endpoint or an exported JWKS for `inline` registration, and an `iss` claim set to the `issuer_url` you plan to register.